A cause, a place, or a single keyword is enough of a starting point when looking for nonprofits with Claude. Each of the three works as a search criterion, and a keyword can turn up organizations close to home as well as international ones. On the Pro, Max, Ultra, Team, and Enterprise plans, this kind of search comes from the Benevity connector, which queries Benevity's nonprofit database.